**Q: The Zoom rate-limit tables have a column called "Business+". We're a university on an Education account. Does that column cover us?**

Yes, Education accounts fall under Business+. The rate-limits reference in the Zoom plugin, from Anthropic's knowledge-work-plugins repository, lists four account types in that tier: Business, Education, Enterprise and Partners. Business+ is one of three account types in the reference's main REST API table, next to Free and Pro. For example, it gives Business+ accounts 80 requests per second on Light endpoints, compared with 30 per second for Pro.